**Q: Claude API key is in .env now instead of the source code. Safe to commit and push?**

Not until git is ignoring that file. When you keep a Claude API key locally with dotenv, meaning in a `.env` file that your program loads, you must add your `.env` files to your source control's ignore file. For git, that is `.gitignore`, which needs this line:

```
.env
```

Skip that step and the file can be committed with the rest of the project, which may publish the key by accident. Other source control systems have their own ignore file, and the same requirement applies. For cloud environments, prefer encrypted secret storage to dotenv files.